**Protecting session files before leaving 0.17.0 on Kubernetes**

A logistics company runs route-planning agents on self-hosted Claude Managed Agents 0.17.0 in Kubernetes. The operations team turned on automatic cleanup of old files long ago and now plans the move to 0.20.0.

That cleanup needs attention first. On Kubernetes, releases up to and including 0.17.0 can remove files that a session still depends on whenever `dispatcher.retentionDays` is above zero. The fix belongs on the old release, before the upgrade starts:

```yaml
dispatcher:
  retentionDays: 0
```

The team applies this change to the running 0.17.0 deployment. Because they deploy with Argo CD, they push it through Argo CD, as anyone using a similar tool should.

One of their agents is paused for the off-season. For that reason, they leave the value at `0` until the sessions of that paused agent have run again.